# Questions and answers: the Claude Academy AI-native SDLC playbook

**What does SDLC mean here?**
It stands for software development lifecycle, the subject of this Claude Academy course.

**Is the playbook only about generating code faster?**
No. Its conclusion is broader than code production. Because models and harnesses have become more advanced, organizations can now change the whole software development lifecycle, of which producing code is one part.

**Where do its recommendations come from?**
Anthropic's Applied AI team carries out these practices daily in its work for customers. The playbook gathers many of those real best practices into one guide, intended as a practical and actionable resource.

**Does it include all of the Applied AI team's practices?**
It consolidates many of them and does not claim to be a complete collection.

**Our platform team works with Microsoft Foundry. Is that part of Claude Code's enterprise deployment?**
Yes. Enterprise deployment of Claude Code covers Microsoft Foundry, along with Amazon Bedrock and Vertex AI.

**Who are the playbook's setup resources meant for?**
They are aimed at the platform team that sets up the controls the playbook describes. Enterprise deployment across Amazon Bedrock, Vertex AI and Microsoft Foundry is one of those items, and setting up Claude Code for the organization is the one to start with.